**Extra rows and columns that coordinate math should ignore**

An image that measures 1000x1000 has sides that 28 does not divide evenly, so Claude extends it to 1008x1008 when it arrives through the Claude API. The new pixels go along the right and bottom edges, leaving (0, 0) at the top left where it was. Dividing a returned coordinate by 1008 would therefore distort it; the correct divisor is 1000, the size before the extension. This step is called padding. It happens automatically for all images, and an application shouldn't perform it ahead of time.